Jun, a software engineer, has watched Claude break down a programming job, use several tools and test its own result. His partner runs operations at a design studio and wishes something would work that way on her proposals, spreadsheets and everyday apps. She has no code repository at all.

Claude Cowork is the product for her. It runs on the same agentic engine as Claude Code. That engine is the loop that lets Claude plan, work across tools and check its own output. Claude Code applies the loop to a codebase, and Cowork applies it to the user's files and apps instead. She selects Cowork in the mode picker on the home page and describes a deliverable, such as a summary built from a folder of proposals, and Claude plans the steps, carries them out and checks what it produced.